FactSet AI-Ready Data is a listing in the Claude marketplace, found at claude.com/marketplace/plugins/factset. It connects FactSet's financial data and analytics to Claude through AI-powered tools. The listing carries the tagline "Access institutional-quality financial data and analytics". A user adds it by selecting the "Add to Claude" button on the listing page, which opens in a new tab.